# Threads, locks and lost connections in a Claude fan-out

When Anthropic's Python orchestration mode example for the Claude API fans a task out, many subagents (independent agent loops) run on separate threads and record their results in one JSON file, the journal. The helper `journaled(prompt, compute)` lets them share it.

Slow work stays outside the lock. The journal lookup and the call to `compute()`, which runs the subagent, proceed unguarded. A thread takes the `threading.Lock` only to save:

```python
result = compute()
try:
    with _journal_lock:
        journal = _load_journal()
        journal[key] = result
        temp = f"{JOURNAL_PATH}.tmp"
        with open(temp, "w") as file:
            json.dump(journal, file)
        os.replace(temp, JOURNAL_PATH)
except OSError as error:
    print(f"[journal] write failed: {error}", file=sys.stderr)
return result
```

Reloading inside the lock picks up entries that other threads saved in the meantime. Writing to the `.tmp` path first and then calling `os.replace`, atomic on both POSIX and Windows, swaps in a complete file.

One consequence is that the journal does not deduplicate inside a wave: two threads holding the same prompt can both miss and both compute. The journal works across runs, where a restart after an interruption recomputes only what never finished. Deleting the file clears that memory.

Storage trouble is kept away from finished work. An `OSError` during the write is reported on stderr while the result still reaches the caller. On the read side, `_load_journal` treats `OSError` and `json.JSONDecodeError` alike and returns `{}`.

Network trouble is fenced in similarly. Each API call passes `timeout=REQUEST_TIMEOUT_SECONDS`, set to 600, so a dropped connection degrades a single subagent without stalling the others. A subagent that breaks is replaced by an error string, and the run carries on.